**A middle gap in preserved thinking**

A middle gap arises when a client deletes a thinking block that has surviving thinking blocks both before and after it. On Claude API models with preserved thinking, including Claude Mythos 5.2 and Sonnet 5.5+, the check on replayed thinking rejects it. The block right after the gap fails, and every block later than that one fails too. Changing the order of thinking blocks is rejected as well. Only runs dropped from the front or the back are accepted.